**Rejected sign-ins (Claude for Government)**

Rejected sign-ins is a list on the Identity and access page of Claude for Government. It shows tenant administrators the people who tried to sign in and were turned away, for example because no routing rule matched them. A routing rule is what places a person in an organization. Each entry records who tried and when. Clicking **Test in preview** on an entry loads that person's email address into Preview routing, the tool that shows how an address would be routed without changing anything.